Workspace-attached user profiles on Claude Platform are replaced by setting up a second workspace. You can't change which user profile a workspace has attached, and files and other data don't move from one workspace to another. For an end customer who stays with you, begin with a new workspace for their new user profile and move their requests to it. After that, take out or delete the old workspace's data as needed, archive that workspace (this can't be undone), and delete the old user profile.